# Worked example: reporting on one web search answer from the Claude API

An application asks Claude, through the Messages API with the web search tool, when Claude Shannon was born. The response ends with this usage object:

```json
{
  "usage": {
    "input_tokens": 6039,
    "output_tokens": 931,
    "server_tool_use": {"web_search_requests": 1}
  }
}
```

**How many searches ran?** One, according to `usage.server_tool_use.web_search_requests`.

**Which query produced which results?** This was a direct search, so the content runs from a `text` block announcing the search, to a `server_tool_use` block named `web_search` with `input.query` set to `"claude shannon birth date"`, to a `web_search_tool_result`, and on to cited `text` blocks. Matching the result's `tool_use_id` to the call's `srvtoolu_...` `id` pairs them.

**What changes under dynamic filtering?** In that mode Claude writes and runs code that filters results before they enter the context window. It requires `web_search_20260209` or later, with Claude 4.6 and later models or Claude Mythos Preview. The report would then meet result blocks from the code execution tool, and it could use the `caller` field on each nested `server_tool_use` and `web_search_tool_result` pair to tell which code execution call made the search.

**Do the citation fields add to 6039 or 931?** A citation's `url`, `title` and `cited_text` count toward neither figure.

**What must the user see?** If the app shows the answer, "Claude Shannon was born on April 30, 1916, in Petoskey, Michigan", directly to an end user, it must include the citation to the Wikipedia page. If the app first rewrites the answer or blends it with its own material, citation display follows what is appropriate after consulting the legal team.